CoinGecko, CoinMarketCap, exchanges and other sources feed the pricing engine that TRES Finance uses for historical token prices. Claude reaches that engine through the TRES MCP pricing queries whenever tokens have transactions without a fiat value. This lookup is the first of two parts; the second is applying the prices that were found. The sequence of looking up and then applying is defined in tres-cost-basis, a skill in the TRES Finance plugin for Claude Code.